**Q: I'd like to show what people are saying as text beside a Zoom meeting in my web app. Is there an event for that, and does anything have to be turned on first?**

A: There is an event, and it has a prerequisite. In Client View, the full-page integration of the Zoom Meeting SDK for Web, `onReceiveTranscriptionMsg` delivers transcription messages. The zoom-meeting-sdk-web skill, part of the partner-built Zoom plugin in Anthropic's knowledge-work-plugins repository, notes that it requires the "save closed captions" setting to be enabled. You subscribe with `ZoomMtg.inMeetingServiceListener()`, the method that Client View uses for in-meeting events:

```javascript
ZoomMtg.inMeetingServiceListener('onReceiveTranscriptionMsg', (data) => {
  console.log('Transcription:', data);
});
```

If the callback receives nothing, check whether "save closed captions" is enabled.